**Getting an MCP task's result without polling**

Must a Model Context Protocol (MCP) client keep calling `tasks/get` to collect the outcome of an asynchronous task? Not when it is subscribed to status updates that the server pushes. Under the Tasks Extension (SEP-2663, created 2026-04-27), polling alongside a subscription is allowed but optional. The reason lies in the payload: the entire task object, with its complete state and final results, is part of the `notifications/tasks` notification itself.